Strict, Standard and Lenient are the three validation modes that a user can pick when an example Claude Code command sets up a plugin's settings file. Lenient means minimal validation only, Strict means maximum validation and security checks, and Standard, labeled recommended, means balanced validation. They answer the single-choice question "Validation mode?", which follows another single-choice question, "Enable plugin for this project?", offering Yes or No. These two questions are the ones posed by `create-settings-command.md` in the plugin-dev toolkit of Anthropic's claude-plugins-official repository.